Which accessor names does a TypeScript developer type to reach API keys, rate limits, service accounts and external keys for customer-managed encryption (CMEK) in the Claude Admin API? The SDK spells them in camelCase, in that order: `apiKeys`, `rateLimits`, `serviceAccounts`, `externalKeys`, each beneath `client.beta.organization`. For reading a list to its end, the TypeScript SDK pages automatically when a call like `client.beta.organization.users.list({ limit: 10 })` is consumed with `for await`.